**Q: When I swap in a newer Claude model, is changing the model string enough, or should I look at my code execution tool version too?**

Look at the tool version as well. Older versions of the Claude API's code execution tool aren't guaranteed to stay compatible with newer models. Whenever you adopt a new model, check which tool versions are supported and prefer the newest one your integration supports. The current versions are `code_execution_20250825`, `code_execution_20260120` and `code_execution_20260521`. If your code still names `code_execution_20250522`, you're on an older version that is Python only, while the current versions support Bash commands and file operations. A migration path exists from `code_execution_20250522` to the latest version.